**`options.RefreshInterval` in a C# MCP server**

`RefreshInterval` is the `AddJwtBearer` option that shortens how long a C# Model Context Protocol (MCP) server can refuse a new signing key. ASP.NET Core downloads the authorization server's keys again every 12 hours, or when it meets an unknown key, and returns `401` for that key until the download finishes. By default this happens at most once every five minutes, so a new key may be rejected for that whole period.

```csharp
.AddJwtBearer(options =>
{
    options.RefreshInterval = TimeSpan.FromSeconds(30);
})
```